**Does `post-session` cover preempted VMs?**

*We host Claude Code self-hosted runners on VMs that can be preempted. Our `post-session` hook pushes a rescue branch. Are we protected?*

Not against preemption. The `post-session` lifecycle hook fires when a session that spawned a child process ends, but it has no chance to run if the runner itself terminates abruptly, as in a VM preemption or a power loss. For guarantees in those cases, take snapshots periodically from inside the session with a Claude Code `PostToolUse` hook. That is a different mechanism: Claude Code hooks execute within the session, while lifecycle hooks execute on the runner around it. Self-hosted environments are in public beta on Team and Enterprise plans.